**Comparing backup time with pause time**

The age of a backup decides whether a pause survives recovery on a self-hosted Claude Managed Agents server. A pause request made after the backup was taken is lost, and the same holds for a forced stop. An agent that was halted in that interval can therefore take on work again without anyone unpausing it. The operation that causes this loss is a database restore.